**Thinking block clearing: defaults by Claude model**

Thinking block clearing is a strategy within context editing, a beta Claude API feature. Identified as `clear_thinking_20251015`, it decides what happens to the `thinking` blocks that Claude produced in earlier assistant turns. The trade-off has two sides: preserved blocks maintain reasoning continuity, and cleared blocks return space to the context window.

A request that omits the strategy gets a default set by the model's class and version.

| Class | All prior thinking is kept | Only the in-progress turn's thinking is kept |
| --- | --- | --- |
| Opus | Claude Opus 4.5 and later | Claude Opus 4.1 and earlier |
| Sonnet | Claude Sonnet 4.6 and later | Claude Sonnet 4.5 and earlier |
| Haiku | Claude Haiku 5.5 and later | Claude Haiku 4.5 and earlier |
| Fable and Mythos | Every model | None |

The version number alone is a poor guide. Claude Opus 4.5 retains all prior thinking by default, while Claude Sonnet 4.5 and Claude Haiku 4.5 retain it only for the current turn.

A turn and a thinking block are also different units. One assistant turn may hold several content blocks, as happens with tool use, and several thinking blocks, as happens with interleaved thinking. "The turn in progress" can therefore cover more than one block of reasoning.

Including `clear_thinking_20251015` replaces the default. For an application that calls more than one model class, the recommended practice is to include it and give `keep` an explicit value. The request needs the beta header `context-management-2025-06-27`.